**Q: I came across something called "Arca FDA, Trials & PubMed" while browsing Claude add-ons. What is it?**

Arca FDA, Trials & PubMed is a plugin listed in the Claude marketplace at claude.com/marketplace/plugins/arca-life-sciences. Its listing describes it as free biomedical research and regulatory intelligence. The material it covers includes FDA guidance, warning letters, drug labels, device approvals and scientific literature, and results come with citations to the original sources, so a finding can be traced back to the record it came from. The listing also calls it Arca Life Sciences, the name that appears in the URL, and says no account is needed. You install it from the listing's "Add to Claude" button.